**Profiling our coding agent, I see each Claude request body getting bigger than the last, and most of it is history the API has already seen. Is that simply how the Messages API works?**

That is how it works when you call it statelessly: each turn uploads the full conversation, and the API validates and tokenizes all of it again. Message threads, a beta feature of the Messages API, exist for this case. The API holds the conversation on the server for a short time, and every request after the first carries only the messages added since the previous response. Long chats and agent tool loops are the intended fit. You opt in with a `thread` field on `POST /v1/messages`. Storage is best-effort, so keep your own copy of the history as well.